**Q: In the S&P Global plugin's sales tear sheet, a bare list of company names is enough for Key Relationships, right?**

No. The Sales/BD template of the S&P Global tear-sheet skill requires a parenthetical descriptor on every entry in the Key Relationships lists. The reason is that a sales rep should understand what a relationship means, and a name alone only says who it is with. The template illustrates the pattern with examples such as these:

- "AWS — vendor (primary cloud infrastructure)"
- "Deloitte — partner (implementation for enterprise clients)"
- "Bloomberg — competitor (financial data terminal)"

These are format illustrations. Each gives the company's name, then the type of relationship, then a short note in parentheses about what it involves.